**An implementation map and a phased build sequence**

A design is easier to act on when it names the specific files involved and orders the work, so the design output in the `/feature-dev` workflow includes an implementation map with specific files and a build sequence divided into phases. The same output reports the patterns and conventions that were found, states an architecture decision along with its rationale, and gives a complete component design. These five deliverables come from `code-architect`, an agent of Anthropic's Feature Development Plugin.